**Q: Go. Claude in Amazon Bedrock. Import paths and how to build `Messages`?**

A Go program for the `bedrock-mantle` endpoint imports both the main SDK package and its `bedrock` subpackage. `bedrock.NewMantleClient` returns an error along with the client, so check it first. The user turn wraps a text block in `anthropic.NewUserMessage`, and the params go to `client.Messages.New`:

```go
import (
	"context"

	"github.com/anthropics/anthropic-sdk-go/v2"
	"github.com/anthropics/anthropic-sdk-go/v2/bedrock"
)

func main() {
	client, err := bedrock.NewMantleClient(
		context.Background(),
		bedrock.MantleClientConfig{AWSRegion: "us-east-1"},
	)
	if err != nil {
		panic(err)
	}

	_, err = client.Messages.New(context.Background(), anthropic.MessageNewParams{
		Model:     "anthropic.claude-opus-5-5",
		MaxTokens: 1024,
		Messages:  []anthropic.MessageParam{anthropic.NewUserMessage(anthropic.NewTextBlock("Hello, Claude"))},
	})
	if err != nil {
		panic(err)
	}
}
```

Both import paths contain `/v2`. This sketch discards the returned message, and a real program would loop over its `Content` to find the `anthropic.TextBlock`.